**Q: Experienced OTel user here. My backend expects cumulative metrics, and I assumed Claude Code already sends them that way. Does it?**

It doesn't by default. Claude Code's metrics temporality preference is `delta` unless you change it. The controlling variable is `OTEL_EXPORTER_OTLP_METRICS_TEMPORALITY_PREFERENCE`, and its values are `delta` and `cumulative`. Since your backend expects cumulative temporality, set it before starting Claude Code:

```bash
export CLAUDE_CODE_ENABLE_TELEMETRY=1
export OTEL_METRICS_EXPORTER=otlp
export OTEL_EXPORTER_OTLP_METRICS_TEMPORALITY_PREFERENCE=cumulative
```

A backend that works with delta temporality needs no change, because leaving the variable unset keeps the `delta` default.